Hana tutors adults preparing for language exams, and she holds her planning calls with students on Google Meet. Typing notes while listening makes her lose the thread, so she would like something else to join the call and write things down.

The Meeting.ai connector in the Claude marketplace covers this case. Meeting.ai has a notetaker that can be sent to an online meeting, and a user can ask Claude to dispatch it. Once Hana has connected Claude with her Meeting.ai account, she can use the wording from the listing: "Send the Meeting.ai notetaker to my Google Meet and take notes".

One condition applies. Sending the notetaker to an online meeting requires a subscription plan, so Hana should confirm that she has one before she relies on it for a call.